At an insurance software firm, a contractor named Diego wants one more model than the company's list offers. He adds it to his personal Claude Code settings, then to the project's shared file, then to his project local file. None of the additions has any effect.

His organization defines `availableModels` in managed settings, the settings that an organization deploys to its users. Claude Code normally combines a list key across files, but `availableModels` is an exception: when the managed settings that apply define this list, Claude Code ignores entries added in user, project, or local settings.

Diego can run `/status` to see which managed source is in effect, then ask his administrator to add the model to the managed list. One variation exists: some apps that embed Claude Code can supply their own model list instead.